An office manager at a small real estate agency gets a request from one of the agents, who wants to add a presentation-building tool to Claude. Before agreeing, he asks a simple question: has anyone confirmed who made it?

The tool is myiDecide Builder, a plugin in the Claude marketplace for building and editing interactive myiDecide presentations. Its listing shows a field called "Developer tier", and the value there is "Verified". The marketplace explains the label this way: "Verified plugins come from developers whose identity Anthropic has verified." The listing also reads "Made by iDecide Interactive". Taken together, these tell him that the developer is iDecide Interactive and that Anthropic has verified that developer's identity. The explanation of the label speaks about who the developer is, which is the question he raised.